**Refused, unused, unsupported: three ways `ant` options fail**

Familiar `ant` CLI options break in three different ways on Claude Models on Google Cloud (Anthropic managed). One pair adds a header that the platform refuses and has to be removed: `--workspace-id` and `ANTHROPIC_WORKSPACE_ID`. The workspace belongs in `--google-cloud-workspace-id` or `ANTHROPIC_GOOGLE_CLOUD_WORKSPACE_ID` instead. A second pair is simply not consulted: `--base-url` and `ANTHROPIC_BASE_URL`. Finally, one command has no support on this platform, `ant beta:worker`.